**With Claude Managed Agents in Java, does an agent go away when its session finishes? I figured I'd have to define it afresh for each run.**

An agent outlives the session. Managed Agents agents are persistent, so the pattern in the Anthropic Java SDK (beta namespace) is to create once and reference by ID:

1. Call `client.beta().agents().create(...)` a single time.
2. Store the ID that comes back, read with `agent.id()`.
3. Pass that stored ID to every later `client.beta().sessions().create(...)` call.

The model, system prompt and tools are set on the agent object, so each new session points to that definition through the ID. A hundred runs of the same assistant means one agent and a hundred sessions.